# Self-check quiz: schema failures across Claude platforms and tests

These questions concern `schema_enforcement_failed`, the stop reason that models later than Claude 5.5 can return when a structured outputs response doesn't match its JSON schema.

**1. A client uses OpenAI SDK compatibility. Which value does it see?**
It sees `finish_reason` equal to `length`, exactly as it would at the token limit.

**2. A batch result has the type `succeeded`. Does the output match the schema?**
Not necessarily. A response that stopped with `schema_enforcement_failed` gets that result type too.

**3. Which platform turns the failure into a 400?**
Amazon Bedrock does. For JSON outputs the error says "the response could not be completed to match the schema." A Bedrock stream ends with an error that might leave out the reason.

**4. Can you keep using a message thread after the failure?**
The response can stay in the thread, so send a new create request and begin a new thread without it. If a thread's stream has already sent part of a strict tool call, it ends with an `error` event.

**5. Which schema produces the stop reason deliberately?**
Send this raw JSON schema with a short prompt to a model that returns the stop reason:

```json
{"type": "object", "properties": {"next": {"$ref": "#"}}, "required": ["next"], "additionalProperties": false}
```

Recursive schemas are unsupported. The API accepts this one, and its only proper use is this test.

**6. The test stopped at the token limit instead. Why?**
`max_tokens` was probably below 1,024 (`maxTokens` in Java and PHP, `MaxTokens` in C# and Go).

**7. Is the test free, and is it complete?**
It is neither. It is billed normally, and because `content` is empty or holds only thinking, streamed or not, it covers neither cut-short JSON nor strict tool calls.